Ctrl+C detaches the terminal view of `ant beta:sessions connect` (ant CLI 1.32.0 or later) from a Claude Managed Agents session. Ctrl+D does the same when the input line is empty. Detaching does not stop the session, which keeps running. Running the connect command again with the same session ID loads the session's full history.